Hobbyists troubleshooting a 3D printer stay in one support conversation all afternoon, trying a fix and reporting back. The developer's code uploads the entire history to the Claude API on each turn, and that upload keeps growing.

Message threads are the latency lever for a long, growing conversation that would otherwise be uploaded again on every call. They go on top of prompt caching and do not replace it, so the developer keeps caching in place and adds threads.

Three cases make message threads a poor fit, and the developer checks each one. Tasks with a single call, such as the product's one-shot filament recommender, are the first. Code that rewrites conversation history is the second, which matters if the app edits earlier turns to tidy them. The third is a workload that needs context editing or compaction.